No special procedure exists for turning on the Compliance API in a test organization, since test and production organizations follow one enablement process. For a standalone Claude Console organization, the person who enables it is an organization admin, provided the organization is eligible. Two signs indicate that self-service enablement is unavailable: a missing **Compliance API** section, or a page-not-found error, on the Compliance page at `platform.claude.com/data-controls/compliance`.